**Troubleshooting an ongoing job in a Claude Tag channel**

*Claude seems to lack the information the job depends on.* Ask it in the channel: `what can you access from here?` Compare the answer with what an ongoing job needs connected, which is the tracker, the channels where the work takes place, and the docs where decisions are recorded. Connect anything that is missing and ask the question again to confirm.

*Claude missed something it should have raised.* Say so in the thread, then save the pattern. The same habit applies to good results: when Claude surfaces something useful, point it out in the thread and save that pattern too.

*You can't find where the channel's setup lives.* Look under any reply from Claude for the Configure link. It opens the channel's Configure page, where connections, memory, channel instructions, untagged replies and routines are visible and can be managed.

*The page shows a different setup than you expected.* Every channel has its own Configure page, so make sure you opened the link from a Claude reply in the channel where the job lives.

*A colleague can't open the Configure page.* Check two conditions. The page opens for any full member of the channel who is signed in to your organization's Claude account.

*The page opens, but you can't change a setting.* Being able to open the page does not mean everything on it is editable. What you can change there depends on how your organization has set it up.